**Q: I've written my status line script by hand. I figure I now edit the settings and restart Claude Code, right?**

You don't need to restart. Three steps connect a hand-written Bash script on macOS or Linux. First, save it, for example as `~/.claude/statusline.sh`. Second, make it executable so your shell can run it:

```bash
chmod +x ~/.claude/statusline.sh
```

Third, point the `statusLine` setting's `command` to the script in `~/.claude/settings.json`:

```json
{
  "statusLine": {
    "type": "command",
    "command": "~/.claude/statusline.sh"
  }
}
```

Claude Code reloads settings automatically and runs your script as soon as you save the settings file. The status line then appears at the bottom of the interface.